# Access request review: key for an eDiscovery tool

**Request.** One Compliance Access Key for the Claude Compliance API with all four available scopes: `read:compliance_activities`, `read:compliance_user_data`, `delete:compliance_user_data`, and `read:compliance_org_data`. The tool reads chats and files, lists the organization's users, and deletes nothing.

**Outcome.** Approved with `read:compliance_user_data` only. A key takes one or more of the four scopes at creation, and the target is the smallest set that does the job.

**Reviewer's notes, scope by scope**

- `read:compliance_user_data`: granted. Chats, messages, files, projects, session metadata and transcripts, and user preferences all sit behind it. So do user listings and group membership. The requester should understand the exposure: this key can read every chat, file, project, and session transcript in each organization that it covers, including content the primary owner has not seen.
- `read:compliance_org_data`: declined. The request cites the user list as the reason, but this scope does not provide it. It covers organization metadata (names, types, roles, and groups) and the effective settings in force for organizations under the parent organization. The tool uses neither.
- `delete:compliance_user_data`: declined. It permanently removes user chats, files, projects, and code artifacts, and a tool that only reads has no use for it.
- `read:compliance_activities`: declined. The tool does not consume the Activity Feed.

**If deletion is added later.** File a request for a second Compliance Access Key that holds the delete scope. A workflow that both reads and deletes runs on two keys with separate scopes, so that a leak of the read key gives nobody the ability to delete data.